One shared settings file drives every Claude API call at a greeting-card shop. After a developer turns on the mode in which Claude skips reasoning for easy requests, the verse writer works, but the product tagger, pinned to a different model, fails:

```text
adaptive thinking is not supported on this model
```

The mode she enabled is adaptive thinking. This 400 `invalid_request_error` means that the tagger's model has only extended thinking, which is deprecated.

The lasting fix is to move the tagger to a model that has adaptive thinking. Until that move happens, the tagger can use extended thinking, with its own setting apart from the shared file. To choose a replacement, she reads `capabilities.thinking.types` from the Models API, which shows the values each model accepts.